`claude_insights_report_triggered` is the activity type in the Claude Compliance API feed (`GET /v1/compliance/activities`) that marks a Smart Report being triggered. The person triggering it is an organization admin or a delegate, meaning a member whom the organization allowed to run reports on a limited scope. The report itself is an aggregate analysis of the organization's usage over a date range. It can optionally be scoped to one or more directory groups, to a directory attribute's values, or to product surfaces.